**`model_does_not_support_mid_conversation_system`: cause and where to check**

`model_does_not_support_mid_conversation_system` is the validation error that Claude Managed Agents (beta) returns for a `system.message` event, the event that appends system-level context during a session. Its cause is the agent's primary model lacking support for mid-conversation system injection. To see which models qualify, look at the Managed Agents row in the "Availability of mid-conversation system messages" listing of the Claude Platform documentation.